Twenty-two skills can appear in a routing decision from the Zoom plugin's example `zoom-general` router, found in Anthropic's knowledge-work-plugins repository. Three concern the Meeting SDK (`zoom-meeting-sdk`, `zoom-meeting-sdk-web`, `zoom-meeting-sdk-web-component-view`) and two the Video SDK (`zoom-video-sdk`, `zoom-video-sdk-web`). MCP has `zoom-mcp` and `zoom-mcp/whiteboard`, while event channels have `zoom-webhooks` and `zoom-websockets`. The rest are `zoom-general`, `zoom-rest-api`, `zoom-oauth`, `zoom-apps-sdk`, `zoom-rtms`, `zoom-team-chat`, `contact-center`, `virtual-agent`, `phone`, `rivet-sdk`, `probe-sdk`, `zoom-ui-toolkit` and `zoom-cobrowse-sdk`. The router declares this set as the TypeScript type `SkillId`.